Priya runs two terminals on her Linux laptop, one refactoring a billing module and one writing tests for it. She copies notes between them by hand and wonders what route a note would take if Claude carried it for her.

Claude Code's cross-session messaging lets Claude deliver text from one of her sessions to another. She types something like "Tell the session in my other terminal that the billing interface changed," and Claude writes and sends the message. Both sessions are on the same machine, so the message never passes through Anthropic servers. On macOS and Linux it travels over a per-session socket, and on native Windows it uses a per-session named pipe.

Messaging needs Claude Code v2.1.224 or later on macOS and Linux, including Linux inside WSL 2, and v2.1.234 or later on native Windows.